A financial analyst noticed that a connected service had stopped answering in the middle of a chat, and her habit was to quit Claude Desktop and reopen it in the hope of getting a login screen. A developer nearby had a similar worry about coding work left running over lunch.

Claude Desktop v1.17377.1 (2026-06-30) improved expired sign-in handling on third-party (3P) deployments, for both third-party inference providers and connectors. A sign-in prompt appeared whichever credential type had expired. Connector authentication errors were shown in two places, in Settings and inline in chat, with a Reconnect action.

The analyst could therefore click Reconnect on the error in her chat instead of restarting the app. For the developer, the same release kept background Code sessions signed in across a credential refresh.